Every Sunday, a radio station tags a week of show transcripts in one bulk job on the Claude API. The developer copied the request template from the station's live assistant, and now each entry in the job fails.

The template is the cause. The live assistant uses async tools, where a slow call is first answered with `status: "running"` and Claude calls a declared wait tool when it has nothing else to do. Batch processing isn't available with that feature. In a batch, a request that has the wait tool, or that has `status` on a tool result, ends with an `errored` result. Either one is enough.

For the Sunday job, the developer removes the wait tool from `tools` and sends only ordinary tool results without `status`. Conversations that need async calls stay on regular Messages API requests.